**How can I tell what my Claude plan covered versus what I paid extra for?**

Check the usage dashboard under Settings > Usage in your Claude account. It shows consumption in real time and clearly separates your plan's included usage from usage credit consumption. Usage credits are the pay-as-you-go balance that Pro, Max, and Ultra subscribers draw on after reaching their included limits. You can also monitor current spending, meaning your month-to-date usage credit costs, and review your usage history to spot past consumption patterns and optimize how you use Claude in the future.